# Configuration review: settings that switch off /ship and /steward

A developer reports that Claude Code won't run `/ship`, which opens a pull request and follows up on it, or `/steward`, which follows up on one that is already open. They work in a terminal, and the `Setting sources` line of `/status` (a check for use outside the Desktop app) shows which settings loaded. The review of their own settings files turns up three items.

**`disableBundledSkills`.** Remove it from every settings file of your own that contains it. Both commands come from the built-in Ship plugin, and when a message such as `/ship comes from the built-in plugin Ship` names this setting, the removal comes first. Then, in a terminal session on Claude Code v2.1.359 or later, run `/plugin` and turn on **Ship** on the **Built-in** tab. If your organization turned the plugin off, ask your administrator.

**A `ship-local` entry under `skillOverrides`.** Delete the entry. It explains the message `Skill "ship-local" is disabled via skillOverrides`. When the same message names `steward`, delete that command's entry.

**`CLAUDE_CODE_DISABLE_SHIP` under `env`.** This variable, which requires v2.1.331 or later, turns both commands off, and it can also be set in the shell. It can produce `Nothing started. Claude Code's built-in /ship is turned off while`. When it was set after the session started, the message can be `/ship is turned off right now`, although the variable is only one cause of that message. Unset it, quit, and start `claude` again.

**Out of scope for the developer.** Changing `disableBundledSkills` or a `skillOverrides` entry in managed settings is a request for the administrator.